**The roads to `idle`: a textbook passage on outcome results**

A session in Claude Managed Agents (beta, header `managed-agents-2026-04-01`) that has been given an outcome alternates between producing work and having a grader score it against a rubric. Each grading cycle closes with a `span.outcome_evaluation_end` event, and its `result` determines where the session goes.

The value `needs_revision` keeps the loop alive, because the agent begins a new iteration cycle. Three other values lead to the `idle` state, each for its own reason. With `satisfied`, the work passed and the session transitions to `idle`. With `max_iterations_reached`, the agent gets one final acknowledgment turn before the transition, and the grader does not evaluate again. With `failed`, the rubric does not apply to the deliverables, which happens, for example, when the description asks for one thing and the rubric contradicts it. An `idle` session is therefore no proof of success, and the `result` has to be read.

Reaching `idle` also says little about when files become available. Output files are retrieved through the Files API, and they enter its list shortly after the agent finishes writing them, sometimes a few seconds after the session has gone idle. A client that misses an expected file should pause and list again. Any file that the list does show has completed its upload.

Nor is the session finished once its final evaluation is over. The developer may carry on with it as a conversational session, perhaps to ask about an assumption in the deliverable, or may start a new outcome in it.